Between iterations on an outcome, meaning a target result defined for a session, an agent in Claude Managed Agents (beta) is told how its artifact measured up. It receives a summary of passed and failed rubric criteria, or a confirmation that the rubric has been satisfied. This feedback is the explanation written by the grader, the evaluator that the harness provisions for the outcome.